**Response of Update Bundle Domain**

Update Bundle Domain, a beta Claude Tag endpoint in the Claude API, returns a `BetaClaudeTagBundleDomain` object, which represents a Bundle's network rule. An example 200 response has the fields `id`, `action`, `bundle_id`, `created_at`, `match`, `read_only`, `type`, and `updated_at`. Within `match` are `condition`, `hosts`, `methods`, `path_patterns`, and `ports`.

```json
{
  "id": "apr_01SvpyRQK3nN6eH9uhRA7n1q",
  "action": {"type": "allow"},
  "bundle_id": "capp_011CZkZjLP1cWxj5EtMmdgbq",
  "created_at": "2026-12-01T17:00:00Z",
  "match": {
    "condition": null,
    "hosts": ["example.com"],
    "methods": ["GET", "HEAD", "OPTIONS"],
    "path_patterns": ["^/docs(/|$)"],
    "ports": [443]
  },
  "read_only": false,
  "type": "bundle_domain",
  "updated_at": "2026-12-01T17:00:00Z"
}
```